Limiting Claude's web access from an Apple app can concern how many times a tool is used or which domains it reaches. Claude for Foundation Models (Swift, beta) offers an optional argument for each purpose on its web search and web fetch server tools, which are entries in the `serverTools:` list of a `ClaudeLanguageModel`. The count is set with `maxUses`, as in `.webSearch(maxUses: 5)`. The domain restriction is set with `domains`, whose value is either `.allowing([...])` or `.blocking([...])`. `.webSearch` and `.webFetch` accept both arguments.